Customers do not see the awarded supplier's name or price on their quote, but the internal sheet records the supplier, `bid_ref`, bid date, `decided_by` and `decided_at`. The price comes from the awarded break in the selection record (`shared/contracts/supplier-bid.md`), and the date check takes in the production lead time. This applies only when `supplier-quote-request` ran a sourcing event for the outside-processing line and a buyer decision was recorded, the case that the `quote-build` skill in Anthropic's Claude for Manufacturing plugin calls *sourced*.